**Resuming a custom Skill up to ten times**

One resume request may not be the last, so Anthropic Python SDK code repeats it within a fixed bound. After an initial Claude Messages API call has produced `response` from `messages`, each round adds the full response content to the history and resends the container ID, the Agent Skill and the code execution tool:

```python
for _ in range(10):
    if response.stop_reason != "pause_turn":
        break
    messages.append({"role": "assistant", "content": response.content})
    response = client.messages.create(
        model="claude-opus-5-6",
        max_tokens=4096,
        container={
            "id": response.container.id,
            "skills": [
                {
                    "type": "custom",
                    "skill_id": "skill_01AbCdEfGhIjKlMnOpQrStUv",
                    "version": "latest",
                }
            ],
        },
        messages=messages,
        tools=[{"type": "code_execution_20250825", "name": "code_execution"}],
    )
```

The value that keeps the loop going is `pause_turn`, which marks a long-running Skill operation paused by the API.